**Giving a non-Owner access to plugin settings**

Someone who isn't an Owner can still open a Claude organization's plugin settings on the Enterprise plan, provided their custom role lets them view or manage the organization's libraries. With view-only access, the availability settings are missing, and so is the Add menu or Add plugins button. The permission behind this is the Libraries row, found in the roles editor under Organization settings > Roles.